The `docket-watcher` template in Anthropic's anthropics/claude-for-legal repository maps court filings to deadlines using a jurisdiction-rule table that the deploying team configures. When that table does not cover a court, the deadline mapper must never fall back to a silent default. It must instead mark the deadline with these two values:

```yaml
confidence: low
needs_verification: true
```

According to the README, a confident deadline on an obscure court is a sign to treat the rule table as stale until proven otherwise.